**Decision Guide: Does Claude Code's Code Review Fit Your Team?**

Code Review is a Claude Code feature in which a team of agents checks each pull request (PR) for bugs. These questions help in weighing it.

**Are PRs being skimmed?** This is the situation Anthropic built the tool for. In its March 9, 2026 announcement, Anthropic said review had become a bottleneck, with code output per Anthropic engineer up 200% in the last year. It said customers described stretched developers and many PRs getting skims instead of deep reads.

**Could bugs be hiding near the changed code?** Anthropic reported an early access example from TrueNAS's open-source middleware. Reviewing a ZFS encryption refactor, Code Review found an existing type mismatch in adjacent code that silently wiped the encryption key cache on every sync. Anthropic said a human scanning the changeset wouldn't immediately go looking for that kind of issue.

**Is a lighter tool enough?** The Claude Code GitHub Action is still available and still open source. Code Review is the more thorough choice and also the more expensive one.

**Does spending need limits?** Admins can set a monthly organization cap on total spend across all reviews, turn reviews on only for selected repositories, and follow PRs reviewed, acceptance rate and total review costs in an analytics dashboard.

**Do you want automatic approvals?** Code Review does not provide them. A human still approves each PR, and Anthropic describes the tool's role as closing the gap so reviewers can cover what ships.